An Agent in Claude Managed Agents is the object served by `/v1/agents`. It is persisted, so it exists as a stored resource that sessions reference by ID, and it is versioned. Its job is to define the agent's capabilities and persona. Five things make up that definition: the model, the system prompt, the tools, the MCP servers and the skills.